`prefix_binding_mismatch` and model-check entries are kept in separate tallies during a `drop_block` run on the Claude API. The first kind arises when preserved thinking, on models such as Claude Mythos 5.2, finds that the system prompt, tools or messages before a `thinking` block differ from those it was produced with. The second kind relates to switching models mid-conversation, where a distinct check decides whether the current model can read the block. Arm 3 of the three-arm protocol, the fixed-harness run, aims for zero of the first kind only.